Every Monday a bot opens a batch of dependency updates in Aisha's repository. Some break the build, and she spends the morning patching them. Her team's Claude agent already fixes failing checks on human-written pull requests, yet it ignores these.

That agent, PR Steward, skips a bot's pull requests unless three conditions all hold: the repository is on github.com, the repository is set to **On**, and the repository lists the bot. A repository on GitHub Enterprise Server doesn't meet the first condition, so bot pull requests there are skipped.

Aisha's repository is on github.com and is already **On**, so the missing piece is listing the bot. Even then, the timing differs from a person's pull request. On a bot's pull request, PR Steward starts automatically only after a check fails. PR Steward is in public beta on Team and Enterprise plans.